**Update a Memory Store (Claude API, beta)**

Update a Memory Store is a beta endpoint of the Claude API, called as `POST /v1/memory_stores/{memory_store_id}`. It edits a memory store that already exists, where a memory store is a named, workspace-scoped container for agent memories. The request body can carry three parameters: `name`, `description` and `metadata`. None of them is required, so a caller includes only the ones it wants to change. A body that renames the store looks like this:

```json
{"name": "support-notes"}
```